Marisol runs the office at a small architecture practice, and a colleague keeps telling her that Claude can be taught the firm's way of handling a recurring job. She assumes this means installing complicated software and wants to know what the thing physically is before she spends time on it.

Her colleague is describing a skill. Anthropic's "Complete Guide to Building Skills for Claude" defines a skill as a set of instructions, packaged as a simple folder, that teaches Claude how to handle specific tasks or workflows. The definition has three parts. The content is instructions, the packaging is a folder, and the purpose is teaching Claude a particular task or workflow. For Marisol, that means choosing the job she wants handled, writing instructions for it, and packaging those instructions in a folder.